**Q: I have a claude.ai account, but I run Claude Code with an API key. I assumed that having the account was enough for this session to message my other sessions under that login. Why is it refusing?**

What counts is how the sending session itself signs in. A Claude Code session that authenticates with an API key, an auth token, a profile or workload identity can't send cross-session messages (messages from one session to another) under your claude.ai login. When it tries, Claude Code shows:

```
this session signs in with an API key, an auth token, a profile or workload identity, so it can't send under your claude.ai login
```

Your API-key session is the first of the four sign-in types named there.